A technical writer at a furniture maker has inherited a script that asks Claude to draft assembly notes. The instructions inside it are one long paragraph in which requests, background and pasted product data all run together, and he wants to learn how to rewrite it properly.

Claude Academy covers this in the "Prompt engineering techniques" module of its course "Building with the Claude API". After an opening lesson called "Prompt engineering", the module teaches four techniques, one lesson each: "Being clear and direct", "Being specific", "Structure with XML tags" and "Providing examples".

For his tangled paragraph, the lesson on structuring a prompt with XML tags is the closest match, and the one on examples suits the finished assembly notes he already has on file. He can then take "Quiz on prompt engineering techniques", which ends this third module.